Priya is building a video conversion server with the Model Context Protocol (MCP). She wants a user to ask for a clip by name and have Claude locate it, and she needs to know which calls happen in which order.

MCP roots fit this design. Roots are the files and folders on the local machine that a server is granted access to. Claude Academy's example workflow has four steps:

1. The user asks to convert a video file.
2. Claude calls `list_roots` to see which directories it can access.
3. Claude calls `read_dir` on those directories to find the file.
4. After finding it, Claude calls the conversion tool with the full path.

The lookup is automatic from the user's side, so a request such as "convert biking.mp4" is enough. Priya still has to write the access checks herself, because the MCP SDK does not enforce root restrictions.